After building code that creates video collections in Zoom, a nonprofit's volunteer developer wants to attach those collections to the organisation's channel, and assumes the permission he used for creating them will do. The granular OAuth scopes reference in the oauth skill of the partner-built Zoom plugin (anthropics/knowledge-work-plugins) shows otherwise. In Zoom Video Management, the endpoints that handle a channel's playlists have scopes of their own, separate from `video_mgmt:write:playlist` and the other scopes for playlists themselves:

```
Add channel playlists      video_mgmt:write:channel_playlists
List channel playlists     video_mgmt:read:list_channel_playlists
Delete channel playlists   video_mgmt:delete:channel_playlists
```

All three are also listed with an `:admin` suffix, such as `video_mgmt:write:channel_playlists:admin`. To add playlists to a channel he needs the `channel_playlists` write scope, and to see which playlists a channel holds he needs `list_channel_playlists`.